The Kubernetes MCP Server, which manages a cluster via the kubectl command-line tool, has more kubectl-prefixed tools than its get, describe, create, apply, delete and logs tools. Its tool list in the Claude plugin marketplace on claude.com names five others:

```
kubectl_patch
kubectl_rollout
kubectl_scale
kubectl_context
kubectl_generic
```

The listing gives these five by name in its Tools list without describing them individually.